A technical writer drafts a manual on a separate branch of her team's GitHub repository. She wants the agent's sessions to see that draft work instead of whatever the repository normally opens on.

The `anthropic_beta_deployment` resource of the Anthropic Terraform provider lets her choose with `resources.github_repository.checkout`, which selects the branch or commit to check out. Left unset, it defaults to the repository's default branch. It has two nested attributes. `branch` holds `name`, the branch name to check out, and `commit` holds `sha`, the full commit SHA to check out.

For her draft she names the branch:

```terraform
github_repository = {
  url      = "<GitHub URL of the repository>"
  checkout = { branch = { name = "<branch name>" } }
}
```

To use one particular commit, she would write `checkout = { commit = { sha = "<full commit SHA>" } }` instead.